Dispatchers at a plumbing company paste job notes into a tool that returns a tidy summary, and waiting ten minutes on a stuck call is not acceptable to them. The end-of-day report is longer and deserves more room.

In the Anthropic TypeScript SDK, requests time out after 10 minutes unless `timeout` (in milliseconds) says otherwise. A value in the constructor applies to every request; a value in the second argument of `client.messages.create()` overrides it for that call.

```typescript
const client = new Anthropic({ timeout: 60 * 1000 });

await client.messages.create(
  {
    max_tokens: 1024,
    messages: [{ role: "user", content: "Write today's job report" }],
    model: "claude-opus-5-6"
  },
  { timeout: 120 * 1000 }
);
```

The limit is per attempt. There is also a side effect: any `timeout` value switches off the check by which the SDK refuses non-streaming requests it estimates will run past 10 minutes (`max_tokens` above 21,333).